For a daily or short-period operational review of Google Ads, the HireOtto Marketing Skills plugin for Claude offers a skill that checks for interruptions in delivery and changes in spend, and looks at serving diagnostics and the pacing of shared budgets. HireOtto names this skill google-ads-daily-ops.